Jonas, a frontend contractor, wants a leaner setup and tries to switch off a plugin that arrived from his client's claude.ai organization. Claude Code refuses:

```text
Plugin "<name>@synced" is required by your organization and can't be disabled here. Contact your admin to change it.
```

The plugin is synced from claude.ai, and the organization has marked it as required. A required plugin can't be turned off with `claude plugin disable`, and the **Installed** tab in `/plugin` refuses as well. Claude Code saves no change, so the plugin remains enabled.

Jonas then tries disabling a second plugin that the required one depends on. Claude Code blocks that too, and this time the message names the required plugin that needs it. Changing the required status is up to an Owner of the claude.ai organization.